Agents can alter an application's state transitions dynamically, with safety, and hot-reload the change with no trip through CI (continuous integration), according to Datadog VP of engineering Sesh Nalla. The transitions are held in a table as data, instead of existing as control flow buried in service methods. Nalla was describing the transition table in Temper, the verified, policy-driven runtime that Datadog built for agents.